**Q: If the second model is too busy to take over from the first, what kind of failure does my app see?**

It sees a refusal, not an error. With server-side fallback on the Claude API (beta, `server-side-fallback-2026-07-01`), a refused request is retried on a fallback model, but that model's 429 or 529 error is never passed on to you. The response is the previous model's refusal, and `stop_details.recommended_model` names the fallback model that was rate limited or overloaded.

Server errors are treated differently once the fallback attempt is underway. A server error that occurs after that attempt has started does reach you, exactly as it would on a direct request, so keep your normal handling for it.